Getting a new hire's whole development environment set up on the first day can come down to one markdown file. The hire points Claude at the right file to bootstrap the setup, and Claude revises the file whenever it runs into something broken or outdated along the way. That is the practice at Emergent, as its co-founder and CEO Mukund Jha described it to Michael Segner's "The Claude Code guide for startups," which Anthropic published on August 20, 2026.